**Handling `runner_pool_restricted` in a Claude Tag settings sync**

*Sync job got `runner_pool_restricted` on a Slack channel. Now what?*

The Claude Tag API refused the environment setting because a restricted runner pool is involved. That's an environment which only some members may use and which an organization owner chooses in claude.ai.

Do two things. Resend the other settings without the environment, and report the difference to an organization owner. The resend is necessary because a rejected setting causes the API to store none of the settings in that request, so your other changes haven't been applied yet.

Build this branch into the step of your version-control sync that sends differing settings and clears undeclared ones. The Claude Tag API is a beta available to Claude Enterprise organizations only.